A marketing coordinator at a commercial cleaning firm has one outreach sequence that worked well with office managers, and he wants to reuse it for dental clinics, add new people to it and see how it performs. He asks whether a plugin for Claude has tools for that kind of work.

The Seamless plugin in the Claude marketplace lists nine tools with "campaign" in their names. Six concern campaigns as a whole: `create_campaign`, `clone_campaign`, `delete_campaign`, `add_contacts_to_campaign`, `execute_campaign_action` and `get_campaign_metrics`. Three more concern campaign steps: `create_campaign_step`, `delete_campaign_step` and `execute_campaign_step_action`.

Going by the names, his three goals line up with `clone_campaign` for reuse, `add_contacts_to_campaign` for the new people and `get_campaign_metrics` for results. Campaign management is one of the three areas that the listing says Seamless.ai connects for B2B companies, alongside prospecting and outreach.